**Why a managed Windows PC can run a newer Claude build than the one assigned**

A device can move past the Claude version that its MDM (device management tool) assigned, because the app looks for new releases roughly every four hours and installs them on its own. This is the default auto-update behavior of Claude Desktop for Windows. Team and Enterprise administrators avoid a clash by naming a single update owner, the MDM or Claude Desktop itself, ahead of the rollout.